curl's `-G` flag sends the `-d 'policy=policy'` data as a query parameter, which suits the Claude API's beta List Eligibility Lists endpoint because it is a GET method. The call authenticates with a bearer token taken from `$ANTHROPIC_API_KEY` and adds the version and beta headers. Replace the value `policy` with the policy attestation key of the list you want. Only Anthropic-approved platforms can call this endpoint.

```bash
curl -G https://api.anthropic.com/v1/user_profiles/eligibility_lists \
    -H 'anthropic-version: 2026-10-21' \
    -H 'anthropic-beta: platform-efs-attestation-2026-11-05' \
    -H "Authorization: Bearer $ANTHROPIC_API_KEY" \
    -d 'policy=policy'
```